After most training sessions, a marketing lead ends up with pages of scribbled notes and no idea where to begin the following week. By Monday, the notes sit unread and her routine is unchanged.

The Virtual Claude Workshop, a 1.5-hour session from Anthropic presented with Tenex, is set up to end differently. Each attendee leaves with a guide titled "Your First Week with Claude." The guide is personalized, and it is already saved by the time the session finishes, so she has nothing to assemble afterward. The workshop's stated aim is that people "Leave with a plan, not a pile of notes," and it describes the guide as ready to open on Monday morning. Her next step after attending is to open that saved guide at the start of the week.